A bot run by the Telegram plugin for Claude Code ignores group chats until each one is enabled. Once enabled, a group reaches the bot only through @mentions and replies, because `requireMention` defaults to `true`. Limiting triggers to certain members takes `--allow id1,id2`; handling every message takes `--no-mention`, together with turning off Telegram's privacy mode. Both are flags of the command that opts a group in, `/telegram:access group add`, and its counterpart `/telegram:access group rm` switches the group off again.

```
/telegram:access group add -1001654782309 --allow 412587349,628194073
```